**I ran `ant apply` and it says my agent was created. Why isn't it doing anything?**

Creating the agent and running it are separate steps. `ant apply`, a command in the `ant` CLI (version 1.30.0 or later), creates and updates Claude API resources from files in your repository. For example, this command turns a Markdown file into an agent:

```bash
ant apply agents/summarizer.md
```

To run that agent, start a Claude Managed Agents session. You can start the session from the `ant` CLI or from an SDK, and this works for agents that `ant apply` created as well as ones it updated. The agent's ID appears in the apply output and is recorded in the lockfile, `claude-lock.json`.